**`anthropic-beta: agent-memory-2026-07-22` on memory store deletion**

`agent-memory-2026-07-22` is the `anthropic-beta` value sent in Anthropic's example requests for the Claude API's beta Delete a Memory Store endpoint, `DELETE /v1/memory_stores/{memory_store_id}`. Those examples pair it with `anthropic-version: 2026-10-21`. The same pair appears in the examples for the Claude API, Claude Platform on AWS and Google Cloud (Anthropic managed). The call they accompany can't be undone.

```bash
-H 'anthropic-version: 2026-10-21' \
-H 'anthropic-beta: agent-memory-2026-07-22'
```